**Q: The system prompt for our research agent says "do not search for the benchmark answers online." The agent runs on the Claude API with web search turned on, and the question set is public. Does that instruction cover us for the eval?**

It doesn't. A "don't look" line in a prompt is not a defence. The ground truth (the expected answers your grader scores against) has to be unreachable by construction, and for a model with search, the open web counts as reachable. Either the answers aren't on the web or the model under test doesn't get search.

Audit the other leak paths too: files in the sandbox, a checked-out repo, leftover commit history, and any grader prompt that the model can see.